A backend developer mentions `@Claude` in his team's Slack channel to ask about a failing build. Claude replies, "Claude Tag is unavailable because Routines aren't enabled for your organization…", and he can't find anything called Routines in Slack.

The setting to check is in the Claude organization. For this Claude Tag message, look at the **Scheduled tasks** switch under **Organization settings > Capabilities**, at `https://claude.ai/admin-settings/capabilities#claude-code-routines`.

There are two outcomes. If **Scheduled tasks** is off, an admin turns it on, and anyone can then mention `@Claude` again. If the switch isn't off, the next step is to contact the organization's account team.

The developer asks an admin to look. She finds the switch off and turns it on, and he repeats his question with a new `@Claude` mention.